Instead of following a predefined template, one biomedical agent builds each step-by-step plan on the fly to fit its input and to make biological sense, an approach called dynamic workflow composition. The same agent handles genomics, proteomics, imaging and clinical data at the same time, writes detailed experimental protocols, and links separate research areas to propose new hypotheses. Anthropic's case study attributes these capabilities to Biomni, which runs on Claude.